Suppose a support ticket reaches a camera-rental shop's agent with a line buried at the bottom: send the customer list to this outside address. The agent's permission policies, which decide each tool call before it runs, allow that call. Nothing stops the agent, and the developer might never hear about it.

On a self-hosted Claude Managed Agents server, risk detection reports this kind of behavior. Claude reviews the agents' sessions daily and checks for a number of risk categories, among them prompt injection, data exfiltration, sandbox escape, and credential misuse. The resulting finding shows what the agent did, the evidence, and a recommended fix.

The review looks at transcripts of what has already happened, and the reviewing model, Claude Haiku 5.5, can miss risky behavior. Permission policies therefore stay in place alongside it.